One MCP `headersHelper` script can serve several servers in Claude Code because version 2.1.85 began supplying such scripts with two environment variables, `CLAUDE_CODE_MCP_SERVER_NAME` and `CLAUDE_CODE_MCP_SERVER_URL`. That release also settled how MCP OAuth locates the authorization server: from 2.1.85, Claude Code uses Protected Resource Metadata discovery, following RFC 9728.